`sudo rm -rf data` is the credential-removal command when tearing down an MCP tunnel deployed with Docker Compose on Claude Platform (research preview):

```bash
sudo rm -rf data
```

It deletes `data/`, the home of private keys and certificates, including `data/tunnel-token` from the programmatic flow. In the manual flow the tunnel token lives in the shell environment instead. Neither `config/` nor `docker-compose.yaml` holds secrets, so they can stay for re-provisioning or be removed too.